`~~data warehouse` is the placeholder that the finance plugin in Anthropic's knowledge-work-plugins GitHub repository uses for whichever data warehouse the user connects. CONNECTORS.md lists three included servers for it: Snowflake, Databricks and BigQuery. Snowflake and Databricks each carry an asterisk whose footnote reads "Placeholder — MCP URL not yet configured", while BigQuery has no such mark. Redshift and PostgreSQL appear separately as other options for the category rather than as included servers.